**How the MCP Inspector CLI types tool arguments**

The MCP Inspector's command-line client (`mcp-inspector --cli`) connects to a Model Context Protocol server, sends the one request named with `--method`, prints the result and exits. For `--method tools/call`, arguments can be given with `--tool-arg key=value`. A shell delivers only text, so something has to decide whether `1` is a number or a string. The tool's input schema makes that decision.

```bash
mcp-inspector --cli <server> --method tools/call --tool-name mytool \
  --tool-arg key=value --tool-arg count=1 --tool-arg 'options={"format":"json"}'
```

Here `<server>` stands for the target: a stdio command, a URL, or a named server from a config file.

There are three cases, depending on what the schema says about the key.

1. **Declared `"type": "string"`.** The text goes through as typed. `zip=10001` arrives as `"10001"`, and `version=1.10` arrives as `"1.10"` with its trailing zero intact.
2. **Declared `number`, `integer`, `boolean`, `object` or `array`.** The value is JSON-parsed, so `count=1` sends `1` and `options={"format":"json"}` sends an object. If the value does not parse to the declared type, the run ends with a usage error, exit code `1`, that names the key.
3. **Undeclared, or declared with a union type.** The CLI JSON-parses the value when it can and sends the text when it can't.

An empty value, written `key=`, is the empty string. String and undeclared properties receive `""`, while a typed non-string property treats it as a usage error.

One limit applies wherever JSON parsing happens: an integer past ±2^53 is refused instead of being silently rounded. To send such a value as a string, declare the property a string in the schema, or quote the value, as in `id='"12345678901234567890"'`.